**What kinds of Cowork skills was Zapier actually building? I'd like real examples before I write my own.**

Joe Stych, Zapier's Head of Product Marketing, named three in Anthropic's customer Q&A about Claude Cowork, the Claude product that completes tasks autonomously for knowledge workers. Skills, as Stych described them, are reusable instructions loaded into Cowork. His first example was a PMM (product marketing) homepage concepting skill that covers voice, positioning and page structure. The second was daily Slack summary workflows, and the third was Jira triage skills. Stych presented these as examples of skills the company was building at the time of the interview, not as a complete list.